Having finished all six programs of a Code with Claude workshop, a freelance developer had a free afternoon and wanted to know what to study next without learning a whole new system.

The building-blocks README in Anthropic's cwc-workshops repository answers with a list. It says that everything sits on the same API as the six programs, which are single Python files written against the plain Messages API, and that each of these topics is worth twenty minutes:

- Search results as content blocks, with citations back
- Structured outputs
- Agent Skills in the API
- MCP connector
- Prompt caching
- Message Batches
- Claude Agent SDK

The README names the tool use docs as the place to start. At twenty minutes apiece, the developer could open those docs first and then work through all seven topics in under two and a half hours.